**We're on Claude Team and have Entra P1, so I assume we can turn on SCIM to sync our users automatically. Right?**

No. The Microsoft Entra ID P1 or P2 license is one requirement for SCIM provisioning, in which Entra provisions users into Claude automatically, but the Claude plan matters too. SCIM is available only on Claude Enterprise plans and eligible Console organizations. On a Team plan, you skip the SCIM step of the Entra setup and can use JIT (just-in-time) provisioning instead. Single sign-on through Entra ID still works on Team. An Enterprise plan or eligible Console organization that wants SCIM needs the P1 or P2 license in place as well.